**I've just been asked to get our company started on AI, and I assumed Anthropic would say to run a pilot first and worry about governance later. Is that the advice?**

No, the order is the other way around. In Anthropic's Enterprise AI Transformation Guide, the first of three steps is called "Lay the foundation," and governance belongs to it. At this stage an organization builds what Anthropic calls a solid AI foundation, and the guide lists three things it includes: strategy development, stakeholder alignment and governance. Pilots come afterward, in the second step, "Launch a pilot." The third step, "Scale impact," takes successful pilots across the business.